**Q: Is there an automated way to find out whether my request-building code is safe for preserved thinking on the Claude API?**

Claude Code can check it for you. Run `claude update`, open the repository that builds your requests, and enter this prompt:

```text
/claude-api preserved-thinking-migration
```

Preserved thinking, on models such as Claude Opus 5.5 and Claude Sonnet 5.5, ties each thinking block to what came before it. If that earlier content changes, the block fails the prefix check and the request can get a 400 error. The places to fix are therefore all those where your code changes `system`, `tools`, or an earlier message between requests. If you use a different coding agent, ask it to fix those same places.